The memory tool is a non-beta feature of the Claude API Java SDK, so a request that includes it is sent with `client.messages()`. Its class, `MemoryTool20250818`, is imported from `com.anthropic.models.messages`, the package that also holds the non-beta `MessageCreateParams`. An instance is built with no setter calls and passed to `.addTool(...)`.

```java
import com.anthropic.models.messages.MemoryTool20250818;

.addTool(MemoryTool20250818.builder().build())
```